Missing purchase history, negative balances and unpriced transactions are reconciliation issues that can turn up in crypto records. Someone facing them can ask an AI assistant both to locate the problems and to work through them, provided the assistant is connected to their crypto tax account. The connector that makes this possible, according to its Claude marketplace listing, is Summ.